**Turning off Code Review does not end all reviews**

Members remain able to launch a review from Claude Code even if their organization has switched off "Allow code review". That admin setting decides only whether Claude reviews the organization's pull requests through Code Review, and the Compliance API's effective organization settings list it as the boolean `claude_code_review_enabled`. The tips about Code Review that Claude can add to pull requests have their own switch, "Show tips on pull requests", which the API calls `claude_code_review_tips_enabled`.